Shipping one slash command for Claude Code, with nothing else it depends on, takes only a manifest and a Markdown command file. The manifest needs no field beyond `name`, and the command lives in the `commands/` directory, as these example paths show:

```
my-plugin/.claude-plugin/plugin.json
my-plugin/commands/hello.md
```

This two-file arrangement is what the plugin-structure skill, from the plugin-dev plugin in Anthropic's claude-plugins-official repository, calls the minimal plugin.